Logging is already switched on in a logistics company's dispatch tools, which use Zoom on phones and desktops, but the QA tester assigned to collect the files does not know which folder holds them on each device. The Zoom plugin's "SDK Logs & Troubleshooting" reference, in Anthropic's knowledge-work-plugins repository, lists a default Zoom SDK log location for every platform:

| Platform | Default location |
|---|---|
| iOS | App's Documents directory |
| Android | App's files directory |
| Windows | `%APPDATA%\ZoomSDK\` |
| macOS | `~/Library/Logs/ZoomSDK/` |
| Linux | Working directory |

On the two mobile systems, the logs sit inside the app's own directories. Windows and macOS each have a folder named `ZoomSDK`, while Linux writes to the working directory. The files she gathers can help with debugging and with Zoom support escalations.